A junior associate, handed an illustrator's commission agreement by a publisher client, is tempted to begin marking up the first ownership clause he sees. The ip-clause-review skill, part of the ip-legal plugin in Anthropic's anthropics/claude-for-legal repository, begins differently. Step 1 of its workflow, called Orient, has Claude read the whole agreement once, fast, and establish five things:

- The type of agreement.
- Which side the company is on for IP.
- Who the counterparty is and how sophisticated: individual, startup or BigCo.
- Whether consideration flows for the IP specifically: salary, fee, royalty, upfront payment, equity or none.
- The governing law and venue, and whether the practice profile (the plugin's `CLAUDE.md` file) flags that jurisdiction as escalate/never.

For this commission, the illustrator would be recorded as an individual counterparty. Orient comes before Step 2, the assignment gap check.